**The `sed` command in Claude Code's acceptEdits mode**

`sed` joined the auto-allowed commands of acceptEdits mode in Claude Code 1.0.117, released on September 19, 2025. Auto-allowed commands are the ones that Claude Code permits automatically in that mode. The change was tied to acceptEdits mode in particular, and it named `sed` as the command being added to the list.